A craft brewery's distribution team runs keg-tracking agents, and their model access depends on an internal service that signs assertions. In staging, that service checks a token mounted as a file. In production, it wants a client certificate. The developer needs a configuration for each.

Both methods are supported by a self-hosted Claude Managed Agents server when `inference.credentials.supplier` is `oauth_exchange`. The required setting `inference.credentials.assertion.auth.type` chooses how the server authenticates to the assertion callback.

For staging, `bearer_file` needs `token_file`, the path of a file that holds the bearer token:

```yaml
inference:
  credentials:
    assertion:
      auth:
        type: bearer_file
        token_file: /run/secrets/callback-token
```

For production, `mtls` needs `cert_file` for the server's client certificate and `key_file` for that certificate's private key:

```yaml
inference:
  credentials:
    assertion:
      auth:
        type: mtls
        cert_file: /run/secrets/client.crt
        key_file: /run/secrets/client.key
```

Each of these three settings holds a path, so the secrets stay out of the settings file.